**My app needs Claude to read PDFs and pictures, and a coworker mentioned something about caching prompts. Is any of that in the Claude Academy developer course, and where would I find it?**

All three topics are in the "Features of Claude" module of "Building with the Claude API" on Claude Academy. Image support and PDF support each have a lesson. Prompt caching gets three: an introduction, one on the rules of prompt caching, and one titled "Prompt caching in action". The same module also teaches extended thinking, which is its first lesson, along with citations and, last of all, code execution and the Files API. A quiz on features of Claude wraps it up.